**Scaled without Helm, then the upgrade complained**

Say the number of replicas in a self-hosted Claude Managed Agents deployment on Kubernetes was last changed by something besides Helm. At upgrade time, Helm reports a conflict on `.spec.replicas`. Look at whether any other field appears in the conflict. Provided that the replica field stands alone, repeat the command you ran with one addition, the `--force-conflicts` flag.